The onboarding guide at Noor's company includes a step telling each new hire to open Claude Code and switch to the model the team prefers. People skip the step, and the design systems group wants a different starting model from everyone else anyway. Noor is an organization admin on a Claude Enterprise plan.

An organization default model replaces the manual step. From the claude.ai admin console, Enterprise admins can choose a default model for Claude Code members, either for the whole organization or per custom role. Once it is set, the Default option in the `/model` picker resolves to that model.

Noor can set one default for the company and another for the design systems group's custom role. Members need Claude Code v2.1.196 or later, and the default reaches only sessions authenticated with the Anthropic API.